A 400 error on a Claude API message thread that uses threshold compaction (beta header `compact-2026-01-12`) can come from either of these mistakes. One is sending a request that contains a `compaction` block without this edit in `context_management.edits`:

```json
{ "type": "compact_20260112", "pause_after_compaction": true }
```

The other is sending the edit to a model that lacks threshold compaction support. Claude Opus 4.5, Claude Sonnet 4.5, and Claude Haiku 4.5 are such models.